# Worked example: reporting a violation with per-message verdicts

A reviewer is handling a compliance review case on the Claude API. The case records messages that Anthropic flagged and passed to the organization; it identifies them by ID in its `transcripts` list and contains none of their text. This case has three transcripts, with the placeholder IDs `item_a`, `item_b` and `item_c`, and its own `policy_categories` is `["cyber"]`.

The reviewer decides that `item_a` is fraud, that `item_b` is fine, and gives no separate conclusion on `item_c`. This body goes to the beta endpoint `POST /v1/compliance/review/cases/{case_id}/respond`:

```json
{
  "determination": "violation",
  "policy_categories": ["fraud"],
  "verdicts": [
    {"item_id": "item_a", "determination": "violation", "policy_category": "fraud"},
    {"item_id": "item_b", "determination": "no_violation"}
  ]
}
```

**The overall conclusion.** `determination` covers the case as a whole and is either `"violation"` or `"no_violation"`. Anthropic doesn't compare it with `verdicts`.

**The categories.** A `violation` is sent with one to four `policy_categories`, each listed once, while `no_violation` is sent with none. The reviewer can send `fraud` although the case says `cyber`, because the two lists need not match.

**The verdicts.** This array is optional and may skip messages, so leaving out `item_c` is allowed. No `item_id` can appear twice, and each must be the `item_id` of one of the case's `transcripts`. The first verdict names a `policy_category`, which is optional with `violation` and uses the same values as `policy_categories`. The second omits it, as a `no_violation` verdict should.